Motley AI, a plugin in the Claude marketplace, lets users save business context once. Later analyses then reuse the same definitions. This feature sits alongside the plugin's governed semantic layer, the shared metric definitions, dimensions and table relationships that Claude uses when answering questions about the business database an organization has connected to Motley.